Task-completion evals, which Anthropic says matter most when comparing agent architectures such as multi-agent versus single-loop designs, can be complex to build in some environments. Anthropic's October 22, 2026 article on folding subagents names two sources of difficulty: internal systems that are difficult to replay and user engagement that is difficult to simulate. One approach that Anthropic says has worked for it internally is to record timestamps on important events, so that those events can be replayed later and run as targeted evals.